A language-school administrator wants live text from English conversation classes held on Zoom. Students sometimes slip into their first language, and he wants the text to stay in English mode the whole time instead of jumping between languages.

The RTMS lifecycle guide in the Zoom plugin, a partner-built plugin in anthropics/knowledge-work-plugins, shows settings for this. RTMS streams media from Zoom meetings, and the client states what it wants in the `media_params` object of the media handshake (`msg_type: 3`). The guide's example includes this transcript block:

```javascript
transcript: {
  content_type: 5,          // TEXT
  src_language: 9,          // English
  enable_lid: false         // Fixed language, no auto-switch
}
```

Here `content_type: 5` asks for text and `src_language: 9` sets English as the language. The line he cares about is `enable_lid: false`, which keeps the language fixed with no automatic switching. The same example requests audio plus transcript with `media_type: 9`.